**Marking content for caching without searching for the spot**

Yuki develops a grading assistant for a coding bootcamp and submits student work to Claude in bulk. Her helper function walks through every request to find the final block that can be cached and tags it by hand, and it breaks whenever the prompt layout changes.

The Message Batches API (beta endpoint `POST /v1/messages/batches`) accepts an optional top-level `cache_control` parameter in each request's `params`, the object holding that request's Messages API creation parameters. It takes a `BetaCacheControlEphemeral` value or null. When set, it automatically applies a cache_control marker to the last cacheable block in the request. Yuki can delete her helper and set `cache_control` in each request's `params`, alongside `model`, `max_tokens` and `messages`, instead of on an individual content block.